Noor thinks a type that users import from the Anthropic Python SDK has an awkward name, and she wants to give it a better one. A find-and-replace across the repository would take a minute.

The CLAUDE.md guide in anthropics/anthropic-sdk-python warns against stopping there: an exported symbol must not be removed or renamed, because users import it by name and their import would fail. When something is renamed, the old name stays as an alias of the new one. The file `types/web_search_tool_20250305_param.py` has an example:

```python
UserLocation = UserLocationParam
```

Here `UserLocation` is the old name and `UserLocationParam` is the new one, and code that imports the old name keeps working. Noor's change needs the same kind of line, assigning her new name to the old one.